Ines organizes cooking classes and wants to label everyone who attended the pasta workshop, so she can find that group again. She keeps her students in ActiveCampaign and asks if labels of that kind can be handled through Claude.

The labels she means are tags, and the ActiveCampaign connector's listing in the Claude marketplace names adding tags among the things users can do. The connector includes five tag tools:

```
list_tags
get_tag
get_contact_tags
create_contact_tag
add_tag_to_contact
```

Three of the names begin with `list` or `get`, and two begin with `create` or `add`. For the pasta workshop, `create_contact_tag` and `add_tag_to_contact` are the names that match her goal, and `list_tags` is the name that matches checking which tags her account already holds.